A local Claude Code session, run in Claude Desktop, your terminal, or your IDE, is the better option for tasks that need frequent course correction. It gives you immediate feedback, so you can change direction while Claude is working. A cloud session, which runs on cloud infrastructure, has you waiting for a complete result instead. Choose local when you aren't sure what the right approach is or expect to redirect Claude based on what you see.